Ashby is a plugin in the Claude marketplace, listed at claude.com/marketplace/plugins/ashby. Its tagline reads "Search, analyze, and act on your recruiting data". The plugin connects Ashby to Claude so that users can work in a Claude conversation with their ATS (applicant tracking system) data.